**Q: Which skill in the Automations.app PPC plugin helps with setting up ad experiments?**

Use `ppc-ab-test-design`. This skill, one of the 12 in the PPC & Paid Media Skills - Automations.app plugin on the Claude marketplace, designs three kinds of paid-media study: A/B tests, holdouts, and lift analyses. The designs come with guardrails and with predeclared decisions, meaning decisions that are stated in advance. In the words of the Automations.app listing, the skill is there to "Design paid-media A/B tests, holdouts, and lift analyses with guardrails and predeclared decisions."